Cloud provider IAM controls workspace access on two platforms that offer the Claude Files API. On Claude Platform on AWS, an IAM policy can name a workspace to grant or deny access to it. On Claude Models on Google Cloud (Anthropic managed), an IAM role applies to every workspace in the Google Cloud project, so workspaces within one project don't limit who can read, use, or manage their resources.